`listChanged: true` and `ttlMs` are independent choices for a server under the Model Context Protocol (MCP) specification, version 2026-07-28. A server MAY send the `ttlMs` time-to-live without advertising `listChanged: true` in its capabilities, and the client then relies entirely on TTL-based freshness. A server MAY also do both. In that arrangement the TTL lets the client avoid unnecessary refetches between notifications, and each notification serves as an immediate invalidation signal.